A clinical epidemiologist wants to compare a summary's figures with the original papers. She has seen summaries that round a response count into a loose percentage or drop the interval around an estimate, which makes comparison hard.

The integrator prompt of the Clinical Trial Forecast skill, in Anthropic's anthropics/life-sciences repository, addresses this. It directs the agent that writes the synthesis, a cited summary for one report section, and its instruction on supporting numbers reads "keep n/N, means, SDs, CIs exactly". That covers counts over totals (n/N), means, standard deviations and confidence intervals, all of which are to be carried over as given. The prompt also states plainly: "Do not invent facts."

Under these instructions, a result reported as a count out of a total should appear that way in the synthesis, and a gap in the evidence is not to be filled with a made-up value.